**Q: I'm building both an MCP server and a small client for it. A colleague says the client must run discovery before anything else. Is that true? And can my server skip implementing it?**

It's the other way around. In Model Context Protocol (MCP) version `2026-07-28`, every server must implement the `server/discover` method, but clients don't have to call it.

`server/discover` returns the server's identity, its capabilities and its supported protocol versions in a single request, so it is a convenient first call for a client that wants to learn what a server supports. It is optional because every request already carries the same `_meta` fields, including the protocol version and client capabilities. Your client can send any request directly, such as `tools/list`, and handle a version error if one comes back.